Suppose a reviewer finds a period in which users exchanged chat messages, yet the exported feed shows no view events for those chats. That gap alone is not evidence of missing records. In Anthropic's Compliance API, view events such as `claude_chat_viewed`, part of the `claude_*_viewed` family, track each app's loading pattern. Counting activities in the Activity Feed is the wrong check; trust the full paginated traversal and an overlap or reconciliation pass instead.